**If I let Claude Code fix lint errors in CI, won't it end up committing straight to main?**

Not when the pipeline is set up the way the AI-native SDLC playbook lays out. Write steps are added behind the gates you already have. Branch protection turns anything the agent writes into a pull request, and the agent has no route to push to main.

Fixing lint is a typical write job, along with updating generated docs and addressing review comments through `@claude` mentions. These jobs come second in the rollout, after read-only steps such as triaging a failed build, and each change they produce arrives as a PR.